**I changed a project's tag through the Claude Admin API an hour ago, and reports still put new usage under the old value. Is something broken?**

That matches normal report timing for project tags, a beta feature of the Claude Admin API. A tag change can take some hours to reach reports. During that window, usage that happened after the change can appear under the previous value, or under no value at all.

Reports usually correct this within 1 or 2 days. To check which tags the project has, read them with Get Project Tags, under `https://api.anthropic.com/v1/organizations/apps`:

```
GET /projects/{claude_project_id}/tags
```